Gareth, a technical writer who maintains a docs repository, browses his home directory and finds a file he never made: `~/.claude/projects/<project>/memory/user_role.md`. He wonders who named it and whether Claude Code reads it every time he starts up.

It is a topic file from Claude Code's auto memory, the notes Claude keeps across sessions. Claude saves each memory in a topic file of its own, chooses the filename itself, and lists the file in `MEMORY.md`, the index in the same directory. `user_role.md` is one example of such a file.

Topic files do not load at session start. While auto memory is on, the start of a session loads the `MEMORY.md` index (its first 200 lines, capped at 25KB), and Claude reads a topic file on demand, when a related task comes up.